Suppose a Claude workspace should get 2,000 requests per minute on a model group and go back to the organization's input-token limit. In Python, with Admin API credentials and outside Claude Platform on AWS, the Rate Limits API method for this is `client.organization.workspaces.rate_limits.update`. Pass the group's rate limit ID first without a keyword, name the workspace with `workspace_id=`, and use `None` for the override being cleared.

```python
client = anthropic.Anthropic()

changes = [
    {"type": "requests_per_minute", "value": 2000},
    {"type": "input_tokens_per_minute", "value": None},
]
entry = client.organization.workspaces.rate_limits.update(
    "rlt_01NwFawrTvAijwqn8AjKVBPS",
    workspace_id="wrkspc_01JwQvzr7rXLA5AGx3HKfFUJ",
    limits=changes,
)
for limit in entry.limits:
    print(f"{limit.type}: {limit.value}")
```